Does an older session get looked at again after it changes? In self-hosted Claude Managed Agents it does. A session that existed at the previous risk detection check and has changed since is reviewed alongside the sessions that are new since that check. The run that handles both groups, after the first check's 28-day sweep, is the daily check.